Sketching a settings dashboard for a property management company, a developer draws five tabs: plugins, project tags, Claude Tag, spend limits and Claude Academy enrollments. He intends to point it at whichever Anthropic organization the user picks, and the company has both a Claude Console (Claude Platform) organization and a Claude Enterprise (claude.ai) one.

All five areas are Claude Enterprise features in the Admin API and are not available to Claude Console organizations, so the dashboard should hide those tabs when the Console organization is selected. Two conditions apply on the Enterprise side as well. Project tags and Claude Tag are in beta, which the tabs can flag. Claude Academy enrollments are available except to organizations with HIPAA readiness enabled. The Admin API lives under `https://api.anthropic.com/v1/organizations/`, and the two organization types authenticate with different Admin API keys.